Some products group their available agents in a menu whose label reads "Agents". A partner that adds an option built on Claude Managed Agents (in beta) to a menu like that has a short form available. Because the menu carries the "Agents" label, Anthropic's branding guidelines permit the option to appear under the bare name "Claude".